Lena, an office manager at an architecture practice, is comfortable in a terminal and wants a one-off command to set a contractor back to an ordinary member role in the firm's Anthropic organization now that the project has ended.

A single curl call to the Claude API's beta Update User endpoint, `POST /v1/organizations/users/{user_id}`, handles it. She sets `USER_ID` to the contractor's User ID and `ANTHROPIC_API_KEY` to her key, then runs:

```bash
curl https://api.anthropic.com/v1/organizations/users/$USER_ID \
    -H 'Content-Type: application/json' \
    -H 'anthropic-version: 2026-10-21' \
    -H "Authorization: Bearer $ANTHROPIC_API_KEY" \
    -d '{"role": "user"}'
```

The key travels as a bearer token in the `Authorization` header, and the JSON body names the new role. The `user` role is accepted by Console and API organizations and by Claude Enterprise organizations alike, so this command suits either type.